**Output tokens dominate our Claude API bill. Is there one knob for that, or several?**

There are several, each matched to a different goal:

- **Long visible answers:** specify the exact output shape in the prompt, ideally with an example.
- **Long reasoning:** lower the effort parameter (`output_config.effort`) on models that expose it. This trades capability for cost, so test it against your eval.
- **Tokens spent explaining why a task can't be done:** register a stop sequence, a sentinel string that ends generation when the model emits it.

`max_tokens` is not on that list. The model never sees it, and hitting it only cuts the response off mid-thought, so keep it as a backstop.